Tobias designs the help widget for an online bike shop. A "Get Help" button will soon let an agent watch the customer's page live, and he has to decide what the customer sees before and during that session.

Four recommendations for this come from the customer support co-browsing guide in the partner-built Zoom plugin (repository anthropics/knowledge-work-plugins), which covers the Zoom Cobrowse SDK for real-time shared browsing between agent and customer. Under privacy disclosure, the guide says to inform the customer what the agent can see and to display an "Agent is viewing your screen" banner. Under customer consent, it says to get explicit consent before starting and to allow the customer to end the session at any time.

For Tobias, that means a consent step with an explanation before the session, then the banner and a way to stop once it is running.